**Q: What's in `gates.py` for the merchant agent?**

In Anthropic's repository anthropics/commerce-agents, `gates.py` is a module of the `merchant_agent` package (`merchant-agent/core`), and it holds four things:

- listing and campaign provenance;
- the options hold, under which a family listing (one with `options` and `variants`) is priced and restocked per variant;
- the apply and discard gates;
- the text of the staging reminder.

The guardrail check is not in this file. `check_guardrails` lives in `changes.py`, where it runs at staging and again at apply. As part of the core package, the gates are shared by the merchant agent's three paths, on the Messages API, the Claude Agent SDK and Managed Agents.